**Q: I do document-heavy research myself, so I'm curious which Claude features Evan Dreyer leaned on for the Tahoe Lead Removal Project.**

He named two: Projects and Artifacts. Dreyer, the project's organizer, said in Anthropic's case study that "Claude enabled me to conduct almost all our research by analyzing Bell's historical papers on submarine telephone lines." Projects was the feature he used to upload multiple papers, then compare them, crosscheck them and demonstrate how Bell Labs thinking changed over time. Artifacts served the publishing end of the work, since he used them to present an objective analysis of the research on the project's website.